**Q: How much context does tool search with embeddings actually save?**

The figure in the Claude Cookbook recipe "Tool search with embeddings" (November 24, 2025) is a cut of 90%+ in context usage. The saving concerns the initial context. Loading 19+ tool definitions upfront takes thousands of tokens, while the tool search pattern starts Claude with the single `tool_search` definition and returns relevant tools on demand.

The recipe implements this client-side in Python: embeddings match Claude's query to tools, and definitions come back in tool results, which needs the beta header `anthropic-beta: advanced-tool-use-2025-11-20`. Providing all definitions upfront consumes the context window, increases latency and costs, and makes it harder for Claude to find the right tool.